**Q: What's inside `pulse_model.json`? I keep seeing it come up around the morning plant pulse.**

It is the file that the Operations page of the morning-plant-pulse skill, part of the Claude for Manufacturing plugin, is built from. The engine `pulse_compute.py` writes it with twelve keys: `context`, `freshness`, `normalizations`, `today`, `periods`, `downtime`, `data_problems`, `exceptions`, `lockout`, `diagnoses`, `week_over_week` and `checks`.

Most keys carry a rule for the page. Every assumption recorded in `context` goes in the freshness banner or the run notes, in its own words. The `week_over_week` figures, which compare this week and last, are labelled "from this run's exports, not stored history" unless stored records were read.